OpenTelemetry exports from Claude Code report some MCP servers by name. Version 2.1.323 changed which servers those are: the set of named servers now follows the current connector directory. The change is listed in the changelog of Claude Code, Anthropic's agentic coding tool, and it concerns only the question of which MCP servers appear under their names in the exported data.